A code-review bot has its main model consult a second model on hard pull requests, and it copies that second opinion into a dashboard for engineers to read. The team wants to move the main model from Claude Opus 4.8 to Claude Fable 5.2.

This setup is the advisor tool, which is in beta: an executor model does the work and an advisor model gives advice. A Claude Opus 4.8 executor can pair with an advisor that returns plaintext, such as Claude Opus 4.8. A Claude Fable 5.2 executor accepts only Claude Fable 5.2 or Claude Mythos 5.2, and any other advisor returns a 400 error. Both return advice encrypted, as an `advisor_redacted_result` block that the client can't read.

The team sets the advisor's `model` to `claude-fable-5-2`, or to `claude-mythos-5-2` if its organization is verified for that model, and removes the dashboard's dependency on the advice text.